**Why a route's shape does not always reveal its permission**

Seventy-four IAM permissions authorize 118 routes in Claude Models on Google Cloud (Anthropic managed). The gap between those numbers exists because each route needs one permission, while a single permission may stand behind several routes.

A permission's short name has two parts, `resource.verb`. In `messageBatches.cancel`, the resource is message batches and the verb is `cancel`. In `files.list`, the resource is files and the verb is `list`. Every permission is checked in one of two places, either a workspace or the Anthropic organization. The verbs `get` and `list` mark the read-only permissions.

Guessing a permission from what a call seems to do works often, but three patterns defeat the guess.

*One verb, several routes.* `skills.get` covers four routes: the skill, its version list, one version, and that version's content.

*A child resource treated as a change to its parent.* Adding a skill version with `POST /v1/skills/{skill_id}/versions` and removing one with `DELETE /v1/skills/{skill_id}/versions/{version}` both require `skills.update`. Neither `skills.create` nor `skills.delete` authorizes these two calls.

*A call that looks like a read but is classed otherwise.* `POST /v1/messages/count_tokens` requires `messages.countTokens`. Its verb is neither `get` nor `list`, so it sits outside the read-only set. The predefined role `roles/claude.viewer`, which holds only `get` and `list` permissions on workspace resources, cannot count tokens. `roles/claude.user` and `roles/claude.admin` can.

The route count describes what the permissions cover, and some of those 118 routes might not be available to a given organization. Feature support determines availability, so check it separately from the IAM grant.